Before a short demo for new hires, a trainer wants one slide that shows how much ground a privacy add-on for Claude covers. He needs a count and a rough map.

The DataGrail plugin's listing in the Claude marketplace names 24 tools. Sorted by their names, they fall into several areas:

- integrations, such as `fetch_my_integrations`
- cookies and consent, such as `fetch_cookies` and `get_consent_updates`
- privacy requests and tickets, such as `search_tickets`
- assessments, such as `search_assessments`
- inventory, through `search_inventory`
- risks, through `search_risks`

Of the 24 names, 22 begin with `fetch_`, `get_` or `search_`. The other two are `add_system` and `submit_product_feedback`. The trainer puts the number 24 at the top of the slide and adds that, according to the listing, the plugin automates privacy operations tasks with agentic workflows within Claude.